**Q: New to this. When I activate External Storage through the Claude API, do I just get an OK back, or is there data I can parse?**

There is data. The beta Activate External Storage method returns a `BetaExternalStorage` object, which describes the bucket in your organization's cloud account. The example 200 response has nine top-level fields: `id`, `created_at`, `display_name`, `provider_config`, `setup_template_version`, `status`, `type`, `updated_at` and `user_profile_id`. The value of `type` is `"external_storage"`.

```json
{
  "id": "estrg_01SDCCSbTxrXDpWc1phhtcfK",
  "created_at": "2024-10-30T23:58:27.427722Z",
  "display_name": "display_name",
  "provider_config": {
    "account_id": "111122223333",
    "bucket_name": "acme-safety-retention",
    "region": "us-east-1",
    "type": "aws"
  },
  "setup_template_version": "2",
  "status": {
    "type": "pending_configuration"
  },
  "type": "external_storage",
  "updated_at": "2024-10-30T23:58:27.427722Z",
  "user_profile_id": "uprof_01SDCCSbTxrXDpWc1phhtcfK"
}
```

Notice that `provider_config` and `status` are nested objects in this example.